**Q: For the StockPilot workshop, I figure I only need to run evals after I change the agent. Am I missing something?**

You are missing the baseline. The StockPilot workshop says to run the same subset of tasks before editing and again afterward, so you can see what flipped. The loop is: edit `agents/starter/agent.py`, redeploy to update the agent config (about 15 seconds), run the evals, then open the new session in the Console and read what the agent did.

```bash
uv run deploy starter
uv run evals --agent starter --task <subset>
```

Two tasks, F1 and R9, are slow. Their baseline numbers are provided in `evals/baseline_starter.json`, so you can skip running those yourself.